**Two PreToolUse hooks disagree. Which one wins?**

*A plugin's hook allows a Bash call while my own hook wants a confirmation. How does Claude Code settle it?*

When several `PreToolUse` hooks in Claude Code return different `permissionDecision` values for a tool call, a fixed precedence applies: `deny` > `defer` > `ask` > `allow`. In your case `"ask"` outranks `"allow"`, so the plugin's approval does not override your confirmation. If any hook returned `"deny"`, that would beat all the others and the call would be prevented. `"defer"`, which ends the turn so the tool can be resumed later and requires non-interactive mode with `-p`, outranks `"ask"` and `"allow"` but loses to `"deny"`.